Swapping the working model in a Claude Messages API request can break a call that used to succeed if the request also carries the beta advisor tool. The working model (the executor) is set in the request's top-level `model` field, while the model giving guidance (the advisor) is set in the tool definition's own `model` field, and the two have to be a valid pair. With the Python definition below, a `claude-sonnet-5-5` executor is accepted, but moving to `claude-sonnet-5-6` returns `400 invalid_request_error` with the pair named.

```python
tools = [
    {
        "type": "advisor_20260301",
        "name": "advisor",
        "model": "claude-sonnet-5-5",
    }
]
```